Sixty-four characters was the upper bound chosen for a Model Context Protocol (MCP) tool name, with one character as the lower bound and both ends included. The reasoning was that such a range leaves enough room for most use cases and also prevents abuse. This 1–64 character rule, worded with SHOULD, comes from SEP-986, the Final proposal created on 2025-07-16. Protocol changes after finalization are not reflected there, and the current specification governs.